**`system` and `tools` on a continue request**

On a message thread (beta, Claude Messages API), `system` and `tools` belong to the create request, which starts the server-held conversation. A continue request, one with `"thread": {"type": "continue", ...}`, must omit both. Sending either field returns a 400, and setting it to `null` does not count as omitting it. The keys have to be absent from the request body.